# Comparing the Document and Extend Templates

Two of the output templates in the design-system skill, part of the Design plugin in Anthropic's knowledge-work-plugins repository, describe a single component. The document template records a component, and the extend template proposes a new one. Both draw on the skill's definition of a component: a reusable UI element with defined variants (primary, secondary, ghost), states (default, hover, active, disabled, loading, error), sizes (sm, md, lg), behavior (interactions, animations) and accessibility (ARIA, keyboard).

| Aspect | Document template | Extend template |
|---|---|---|
| Opening | Description of the component and when to use it | Problem: the user need or gap addressed |
| Related components | No such part | Table of existing components, their similarity and why each is not enough |
| Props | Property, type, default, description | The same columns, under API / Props |
| Variants | When to use each | When to use each, plus a visual description |
| States | Default, hover, active, disabled, loading, with visual and behavior | Default, hover, disabled, loading, with behavior and notes |
| Tokens | No such part | Color, spacing and typography tokens used |
| Ending | Do's and don'ts, then a framework-appropriate code example | Open questions |

Tokens here are the atomic values that define the visual language. In the extend template, props, variants, states and tokens together make up the proposed design, and the open questions hold decisions that need design review and edge cases still to resolve.

Accessibility takes the same three-item form in both: the ARIA role, the keyboard interactions and how a screen reader announces the component. The keyboard prompt differs, since the document template asks for Tab, Enter and Escape behavior while the extend template asks for expected interactions.